Artifacts, at claude.ai/artifacts, is where Claude saves everything you make, so you can find it again from any conversation. There you can view all your artifacts in one place, organize them, and start a new one from a template. Templates are starting points for work you will share, and picking one in the Artifacts tab is one of three ways to begin. You can also ask for one in any chat, or select "Output" in the message box and choose a template.